If an upgraded Claude Enterprise project is missing its cost code, check the upgrade date: tags are normally copied during an upgrade, but those done on or before November 30, 2026 may require re-adding them. The project's creator or an Admin API key must do this, since nobody else can tag it, and tagging is not yet possible when trusted devices protect the project. These limits belong to the new version of projects, which is in beta.